While building an inventory tool that lists what each vendor keeps, a developer at a software agency sees that the agency has zero data retention for Claude Code. The developer marks admin security sign-offs in claude.ai as "not stored." That entry needs correcting.

The sign-offs are attestations in Security posture, the claude.ai page that compares an organization's settings with Anthropic's recommended controls. Anthropic stores a control's latest attestation and any comment saved with it. Attestations are stored even if the organization uses any of these:

* customer-managed encryption keys,
* zero data retention for Claude Code,
* a HIPAA-ready Enterprise plan.

The inventory should list the latest attestation per control, plus its comment, as held by Anthropic. The tool cannot confirm comments through the Compliance API, because Activity Feed activities never include them and the Security posture endpoint returns none.